A yoga studio manager already posts her own class announcements on certain days, and she worries that a generated schedule will collide with them before she has a chance to object.

Stage 1 of the worked example for the canva-creator skill, in Anthropic's small-business plugin, shows where that objection fits. Claude presents a posting calendar for the owner's approval, laid out as a table with columns for date, channel, theme, asset type and caption angle. The sample boutique's owner answers: "move Jun 11 to Jun 12, I'm posting about the sale that day. Otherwise great." Claude updates the calendar with that date change and then proceeds to Stage 2, where the Canva designs are created. In the example, a scheduling conflict like the studio manager's is therefore settled at the calendar, before any design work starts.